**Message Batches API on Google managed Claude: yes or no?**

No. Claude Models on Google Cloud (Google managed), the offering Google operates in Agent Platform, doesn't provide the Message Batches API. Four other Claude API endpoints are missing as well: the Models API, the Admin API, the Compliance API, and the Usage and Cost API. Scripts that call any of these five won't carry over.

The Messages API is supported. If you were relying on the Models API to see what's available, search for "Claude" in Google Cloud's Model Garden, which shows the models that a region offers.